The **Add custom connector** dialog in Claude is where you connect a remote Model Context Protocol (MCP) server that isn't listed in the Connectors Directory. The dialog exists in more than one form, and some authentication settings carry different names from one form to another. One form says **OAuth** where another says **Sign in now**, for example, so use whichever label your dialog shows. The server URL you enter is the HTTPS address at which the server accepts MCP requests, such as `https://mcp.example.com/mcp`.